**Okta users not receiving their mapped Claude role**

Users can't be given a mapped role in Claude when their Okta sign-ins carry no group information. This affects organizations that have turned on Enable group mappings, which ties Okta groups to Claude roles or seat types, under either provisioning method: SCIM (automatic, from Okta) or JIT (at first SSO login). Such an organization has to send groups from the Okta SAML app, with a filter covering each Okta group it has mapped. The setting that does this is a Group Attribute Statement, and its name must be "groups."